Before a sprint, Kwame, a backend engineer for a book-club app, is asked by the mobile team what they must have in hand to put Zoom meetings inside their React Native app.

The Zoom plugin for Claude lists the required credentials in its Meeting SDK React Native preflight runbook. There are three groups. The first is the Meeting SDK app credentials, a Client ID and Secret. The second is a Meeting SDK signature/JWT, which the runbook says is generated on the backend, so that piece is Kwame's job. The third is the meeting identifiers, `meetingNumber` and the password.

A further credential, the ZAK, is listed for host start flows when needed. Since club organizers will start meetings as hosts, Kwame notes the ZAK against that flow and checks whether it is needed there.